A developer of a language practice app receives a notice that someone at Anthropic viewed one of the app's requests. He starts comparing timestamps against thousands of lesson chats to guess which one it was.

No guessing is needed. The notice is an `anthropic_access` event from Access Transparency, delivered on the Compliance API Activity Feed, and its `resource_details.id` field identifies the viewed request. The relevant part of an event looks like this:

```json
{
  "type": "anthropic_access",
  "resource_details": { "type": "message", "id": "msg_0ExampleExampleExample" }
}
```

That `msg_...` value is the same message ID that the Claude Messages API returns in the `id` field of every response body. The event's top-level `id` names the activity record, so he should read the nested field. Searching his stored response IDs for it finds the exact lesson request.